A freelance programmer is wrapping an HTTP client for a publisher's editorial agent. She has the URL for editing a container of agent memories and now has to decide which headers her wrapper should let callers set.

The Claude API's Update a Memory Store endpoint, `POST /v1/memory_stores/{memory_store_id}`, is in beta and accepts three optional headers: `anthropic-version` (a string), `anthropic-beta` (an array of `AnthropicBeta` values) and `anthropic-workspace-id` (a string). The documented example requests send these values for the first two:

```bash
-H 'anthropic-version: 2026-10-21' \
-H 'anthropic-beta: agent-memory-2026-07-22'
```

She can use those two values as her wrapper's defaults. Among the examples, `anthropic-workspace-id` appears in the request for Claude Platform on AWS, so her wrapper should expose that header too. Every example also sends `Content-Type: application/json`.